An on-call operations engineer at a travel-booking startup needs a quick look at one customer's stored record in the Claude API. He has a terminal, an API key and the customer's profile ID, and no wish to write a script at two in the morning.

A single curl command against the Claude API's Get User Profile endpoint does it. A user profile is a record of an entity that the platform serves through the API. He sets `USER_PROFILE_ID` to the `uprof_...` value and `ANTHROPIC_API_KEY` to his key, then runs:

```bash
curl https://api.anthropic.com/v1/user_profiles/$USER_PROFILE_ID \
    -H 'anthropic-version: 2026-10-21' \
    -H "Authorization: Bearer $ANTHROPIC_API_KEY"
```

The key travels as a bearer token in the `Authorization` header, and the version header is set to `2026-10-21`. A successful call returns status 200 with the `UserProfile` object as JSON.